To build a progress display for a workflow run in the Claude Managed Agents beta, you need the run's name and the list of phases that its workflow, the program the agent wrote, declares. Both come at the very start. Phase IDs begin with `wrph_`, the run ID with `wrun_`, and the event ID with `sevt_`. The event that carries them is `workflow_run.created`, the first one a run sends:

```json
{
  "type": "workflow_run.created",
  "id": "sevt_...",
  "workflow_run_id": "wrun_...",
  "name": "Find change-of-control clauses",
  "description": "...",
  "phases": [
    { "id": "wrph_...", "name": "Read the contracts", "description": "..." },
    { "id": "wrph_...", "name": "Reconcile the findings", "description": null }
  ],
  "processed_at": "..."
}
```